**Q: I've reviewed enough AI drafts to distrust citations. How can I tell where each one in a policy-diff output came from?**

The policy-diff skill in Anthropic's claude-for-legal repository requires Claude to tag every regulatory citation, cross-reference and policy excerpt with its origin. There are four tags. `[<regulator or research tool>]` marks items retrieved from a primary source, policy library or MCP. `[web search — verify]` marks items pulled from web search. `[model knowledge — verify]` marks items recalled from the model's training data. `[user provided]` marks items that the user pasted in. Start your review with the two `verify` tags, since the skill says those items carry higher fabrication risk and should be checked first. The tags must never be stripped or collapsed in the output.